A credential can still be removed from a Claude Tag Bundle when the Claude Tag API refuses to delete it: an organization owner does so in claude.ai. This route is for organizations that can't use the API's credential endpoints. They learn of the limit from a `403` on the delete request, with a message that begins "Bundle Credentials are not enabled for this organization" and the code `claude_tag_credentials_not_enabled`. The Claude Tag API is a beta available only to Claude Enterprise organizations.